**Q: Almost every idle event I log from Claude Managed Agents shows `stop_details: null`. Am I forgetting to turn something on?**

Nothing is missing. Claude Managed Agents sets `stop_details` to `null` on every turn that wasn't refused, so a log full of nulls is what you'd expect from turns that ended without a refusal. Type the field as nullable and check it before reading `stop_details.type`.

Don't run the logic backward, though. A null `stop_details` on a `session.status_idle` event isn't proof that the turn went through, since `stop_reason.type` can be the only sign of a refusal. Mark a turn as refused whenever either `stop_reason.type` or `stop_details.type` is `refusal`.